**The problem named in the MCP File Uploads Working Group charter**

The charter of the Model Context Protocol (MCP) File Uploads Working Group, first dated 2026-04-23, described how servers coped when they needed a file from the user: they wrote prose instructions asking for a base64 string or a local path. It named two costs of that practice. The user experience is inconsistent, and end users are left to deal with encoding details themselves. The working group aims to solve this problem.